**We're on Claude Enterprise and want Entra to provision accounts automatically. What's the sequence?**

Use SCIM provisioning, which is available on Enterprise plans and eligible Console organizations only and requires a Microsoft Entra ID P1 or P2 license. In the Claude application in Entra:

1. Go to **Provisioning → Get Started**.
2. Set **Provisioning Mode** to **Automatic**.
3. Enter the **Tenant URL** and **Secret Token** from the WorkOS setup flow in Claude's Identity and access settings.
4. Click **Test Connection**.
5. Under **Mappings**, confirm the email attribute points to the same field as your SSO email claim, typically user.mail.
6. Set **Provisioning Status** to **On** and save.

Take care with step 5, since an email mismatch is the most common cause of login failures.